**`transcript_read_server_busy`, HTTP 429, halfway through paging a Compliance API transcript. Restart from page one?**

No, stay on the page you were reading. The local session messages endpoint (`GET /v1/compliance/apps/sessions/local/{session_id}/messages`, for Claude Enterprise organizations) might send this 429 on a very large session, with the code in `error.details.error_code`. It does not mean your organization exceeded a rate limit.

Read the `retry-after` header, wait that many seconds, and send exactly the same request again. If the request had a `page` value, reuse that value. Keep this case separate from the 400 that says a page is too large to read, which very large sessions can also produce: the 429 should be retried, and the 400 should not.